**Pre-release checklist for a job that tidies Claude Enterprise groups**

Run through these items before scheduling automation that prunes members or retires groups through the Admin API for Claude Enterprise (claude.ai). The examples use the Python SDK.

☐ **The job decides it has read every member from `has_more`, never from the row count.** `GET /v1/organizations/rbac_groups/{rbac_group_id}/members` returns only current members of the enterprise's organizations. A request with `limit=100` can therefore return 93 entries with `has_more` set to `true`, and more members follow. Stopping at the first short page gives an incomplete roster.

☐ **Removal calls put the user first.** The two membership methods assign their arguments in opposite ways:

```python
client.beta.organization.rbac_groups.members.add(
    "rbac_group_01UvWxYzAbCdEfGhIjKlMn", user_id="user_01AbCdEfGhIjKlMnOpQrSt"
)
client.beta.organization.rbac_groups.members.remove(
    "user_01AbCdEfGhIjKlMnOpQrSt", rbac_group_id="rbac_group_01UvWxYzAbCdEfGhIjKlMn"
)
```

`add` receives the group ID by position, and `remove` receives the user ID by position with the group ID as the `rbac_group_id` keyword.

☐ **Someone has reviewed the roles attached to each group marked for deletion.** Members of a deleted group keep their place in their organizations but lose the permissions that the group's roles provided.

☐ **Someone has checked for a group spend limit.** If the group had one, deletion ends its application to those members.

☐ **Groups owned by the identity provider are skipped.** These have `source_type: "scim"`, and deleting them or changing their membership returns 400.

☐ **The Enterprise Admin API key has both scopes.** Listing members needs `read:rbac_groups`, and removing members or deleting groups needs `write:rbac_groups`.